No request body is needed to sign a Claude Enterprise member out on all devices through the Claude Admin API (beta); the member's `id` in the path identifies the target. A successful call returns status 200 with the member record unaltered, so the role and other fields look the same as before:

```json
{
  "type": "user",
  "id": "user_01AbCdEfGhIjKlMnOpQrSt",
  "email": "jane@example.com",
  "name": "Jane Smith",
  "role": "user",
  "added_at": "2026-06-12T09:14:03Z"
}
```

The endpoint is `POST /v1/organizations/users/{user_id}/sign_out`, and the Python SDK exposes it in its beta namespace:

```python
client.beta.organization.users.sign_out("user_01AbCdEfGhIjKlMnOpQrSt")
```